An engineer connecting a help-desk knowledge base to Claude Enterprise is scripting an MCP tunnel install on Docker Compose. He sees `${TUNNEL_ID}` in the tunnel client's reference config and is about to paste the real ID over it.

The placeholder stays exactly as written. The ID itself lives in the deployment's `.env` file, and the Compose file passes `TUNNEL_ID` to the `tunnel-client` service's environment. The reference `config/tunnel-client.yaml` reads:

```yaml
relay:
  tunnel_id: ${TUNNEL_ID}
  token_file: /etc/tunnel-client/connect-token
proxy:
  url: http://mcp-proxy:8080
  allow_non_loopback: true
drain_timeout: 60s
servers:
  - name: docs
  - name: search
```

His edit belongs under `servers`, where each of his routes (named mappings to internal servers) replaces `docs` and `search`. After writing this file and `config/mcp-proxy.yaml`, he sets permissions on both:

```bash
chmod 644 config/*.yaml
```